Someone who wants to add ipgeolocation.io's IP geolocation, timezone or astronomy tools to Claude can find them among the plugins in the Claude marketplace on claude.com. The entry to look for is named IPGeolocation.io MCP Server. It comes from ipgeolocation.io itself as the company's official MCP server, and it can be added to Claude from that marketplace page.